**Q: Exact JSON to disable Claude Code telemetry org-wide?**

Use this in your Claude Code managed settings, the policy your organization deploys to developers:

```json
{
  "env": {
    "DISABLE_TELEMETRY": "1"
  }
}
```

The variable sits inside the `env` block, and its value is the quoted string `"1"`. It takes effect for everyone the policy reaches, so coverage depends on your delivery method. With server-managed settings alone, sessions that skip them can keep sending telemetry. Delivering the block through MDM or a `managed-settings.json` file too turns telemetry off on developers' machines. On Linux and WSL, for example, that file lives at `/etc/claude-code/managed-settings.json`.